A developer tells her team lead that her command-line operation permissions in Claude look different from yesterday, and she doesn't remember what they were. The lead, who can call the organization's activity feed, wants a before-and-after comparison.

The Compliance API provides one through `GET /v1/compliance/activities`. In a `claude_user_settings_updated` activity, the `updates` array can hold an entry of type `cli_op_permissions_enabled`, which records a change to the CLI operation permissions setting. `previous_value` is the setting immediately before the change, and `current_value` is the setting immediately after it.

The `_enabled` suffix suggests a true/false switch, but both fields are maps of strings. They are also optional and may be null. To see what moved, the lead compares the two maps key by key when both are present, and handles a null or missing map without assuming it was empty.